**Q: OK, I saved my `roll-dice` Agent Skill in my project. How do I actually test it in VS Code with GitHub Copilot?**

Follow these steps:

1. Open your project in VS Code.
2. Open the Copilot Chat panel.
3. Select **Agent** mode from the mode dropdown at the bottom of the chat panel.
4. Ask something that matches the skill, such as "Roll a d20".

The agent should activate `roll-dice`. Because that skill works through a terminal command, the agent may ask for permission to run it. Allow it, and the agent runs the command and returns a random number between 1 and 20. Before asking, you can also type `/skills` in the chat panel to confirm that `roll-dice` appears in the list.